**List RBAC Role Permissions (Claude API, beta organization endpoint)**

List RBAC Role Permissions is a GET endpoint among the Claude API's beta organization endpoints. It lists the permissions that an RBAC Role grants. The path identifies the role through the `{rbac_role_id}` placeholder and then adds a final `/permissions` segment, so it extends the path used to retrieve that role by ID.

```
GET /v1/organizations/rbac_roles/{rbac_role_id}/permissions
```